An agent's calls to a weather data service keep failing, and Farid, the on-call engineer at an agricultural cooperative, suspects that the secret is not being filled in where the service expects it. He wants to read the current setting, not guess at it.

The beta Claude API reports that setting for Managed Agents vault credentials in `BetaManagedAgentsInjectionLocationResponse`. This object states where in the outbound request the secret value is substituted for its placeholder. Its boolean `body` tells whether the placeholder is substituted in the request body, and its boolean `header` tells whether it is substituted in request header values.

Suppose Farid sees this:

```json
{
  "body": false,
  "header": true
}
```

The secret goes into header values only, so a placeholder sitting in the request body is not substituted.